Moving a Claude Managed Agents application from the hosted service to your own server doesn't call for a different SDK. The routes that the client calls, the event stream that it follows, and the format of the errors that it handles all carry over. The option that offers this is self-hosted Claude Managed Agents, and your Anthropic account team is the contact for requesting access to it.